**Artifact tool in skip-all-approvals Cowork sessions**

The Artifact tool became stricter about local files in Claude Code 2.1.268, for one kind of session: local Cowork sessions set to skip all approvals. In those sessions the tool now refuses a local file that lies outside the session's folders, and it also refuses one behind a symlink. Before the change, it read such a file without asking.